**A huge log dump that seems cut short**

An operations engineer has an agent investigating web server crashes. One shell command prints an enormous log, and what comes back to the model is only a fragment plus a file path. She suspects lost data and considers writing a wrapper that splits output into pieces.

Nothing was lost. In Claude Managed Agents (beta), any tool output longer than 100,000 characters, roughly 25,000 tokens, is automatically written to a file in the sandbox, the filesystem where the agent's file tools work. The model receives a truncated preview together with the path of that file, and it can read the full content from there.

Her wrapper is therefore unnecessary for preserving the log. The platform saves oversized output on its own, and the built-in `read` tool reads files from the sandbox filesystem.